**Five Cargo commands for Claude projects, and when each applies**

Rust projects reach the Claude API through Anthropic's beta SDK, and its setup comes down to the commands below.

```bash
cargo add anthropic
```

This installs the SDK, provided that Rust 1.94.1 or later and a C compiler are present. With an older toolchain, or an older `rust-version` in the project, Cargo selects the community 0.0.x crate in place of the official one.

```bash
cargo remove anthropic
```

Run this when a 0.0.x version was selected. Bring the toolchain or `rust-version` up to date, then repeat the first command.

```bash
cargo add tokio --features macros,rt-multi-thread
```

Tokio accompanies the SDK because the SDK offers async calls only. With these features, the entry point can be `#[tokio::main] async fn main() -> anthropic::Result<()>`, whose last expression is `Ok(())`.

```bash
cargo add anthropic --features admin
```

Add the `admin` feature if the program calls the Admin API. One caution goes with it: clients whose key isn't scoped to one workspace sometimes carry `anthropic-workspace-id` as a default header, and the Admin API refuses that header.

```bash
cargo add --dev anthropic --features test-util
```

The last command enables the mock for tests. A test builds it with `let api = anthropic::transport::mock::MockHttpClient::new()`, lines up a response with `api.push_message(Message::mock("Hi"))`, and gives `api.client()` to the code under test.